# Questions and Answers on the Zoom Rivet Multi-Client Pattern

The Zoom plugin in Anthropic's knowledge-work-plugins repository has a rivet-sdk skill with an example that runs two Zoom Rivet clients together: `chatbotClient`, a `ChatbotClient`, and `teamchatClient`, a `TeamChatClient`.

**Where do the two clients actually meet?**
They meet in the `channels` slash command. Its handler is registered on the chatbot client, but it asks the Team Chat client for data, using the user ID from the `payload` that the handler receives:

```javascript
const result = await teamchatClient.endpoints.chatChannels.listUsersChannels({
  path: { userId: payload.userId },
});
```

**What does the user see in reply?**
The handler turns the channels into a comma-separated list of names and sends it with `say`, the reply function given to the handler:

```javascript
const names = (result.data?.channels || []).map((x) => x.name).join(", ");
await say(`Channels: ${names || "none"}`);
```

When there are no channels, the word "none" takes the place of the names.

**Which client starts first?**
The Team Chat client does. The example awaits `teamchatClient.start()` and only afterwards awaits `chatbotClient.start()`.

**Are handlers registered before or after the clients start?**
They are registered before. The two start calls are the last statements of the async function that wraps the client setup, following the slash-command registrations.

**Should the clients share a port?**
The pattern advises against it. Its operational notes say that the chatbot port and the Team Chat port should be kept unique, and that both should be stated explicitly in documentation and in deployment configs.